On weekdays, an engineer at a museum audio-guide company sits beside her coding agent and answers yes or no whenever it wants to do something. On weekends the same job runs with the office empty, and she needs to settle what happens then.

With Claude Managed Agents (beta, under `client.beta()` in the Anthropic Rust SDK), a tool call can pause for approval under the `auto` permission policy. The decision belongs to `approve`, a function she writes herself. It receives the tool's name and input, then asks a person or applies her own rule. With nobody watching the run, it should deny, and it should never allow every paused call.

```rust
fn approve(name: &str, input: &serde_json::Value) -> bool {
    if !someone_is_watching() {
        return false; // unattended run: deny
    }
    ask_engineer(name, input)
}
```

`someone_is_watching` and `ask_engineer` are her own helpers.